The Managed Agents API on the Claude API includes dreams as a research preview that runs on select models only. A dream reviews past sessions and produces a reorganized memory store. The supported models, by family, are:

- Fable: Claude Fable 5.2, 5.1 and 5
- Opus: Claude Opus 5.6, 5.5, 5, 4.8 and 4.7
- Sonnet: Claude Sonnet 5.6, 5.5, 5 and 4.6
- Haiku: Claude Haiku 5.5